An engineer's role moves toward orchestrating, and later toward building and monitoring loops, in the working model described by Anthropic's AI-native SDLC playbook. Getting there takes a git repository whose worktrees isolate each stream of work, a shared CLAUDE.md context file that every stream reads, and permissions set so that commands the organization deems safe don't stall on approval prompts. A test feedback loop is helpful too, as self-verifying work calls for less supervision. With those in place, one person can run parallel Claude Code sessions, each on its own task.